An in-house patent attorney has already used Anthropic's ip-legal plugin to check whether her company's own product runs into other people's patents. Now a competitor's product appears to use her company's invention, and she asks what the write-up will look like in the other direction.

It will look familiar. In the claude-for-legal repository, the patent mode of the infringement-triage skill produces four things: claim charts, element flags, defense flags and routing to patent counsel. It uses the same format as the `fto-triage` (freedom-to-operate) skill, with "accused product" substituted for "own product," and it refers to that skill for the full output structure.

The skill describes patent mode as the mirror image of the FTO skill, with the same claim charts, doctrine-of-equivalents flag and all-elements rule. The output remains a triage, not a finding of infringement or non-infringement.